Claude in Microsoft Foundry uses the Azure Marketplace as its billing channel and the Claude Consumption Unit (CCU) as its billing unit. Anthropic begins from token usage, rates it in USD at standard per-model, per-feature rates (identical to those in the Claude model pricing table), and applies a negotiated discount if one exists. The resulting amount is converted at $0.01 USD per CCU, and the CCU quantity goes to the Azure Marketplace hourly. A single CCU line item shows on the Azure bill.